Grab's Merchant AI Assistant, built on Claude, gives merchants three kinds of growth-oriented advice described in Anthropic's case study. Its strategic recommendations suggest new menu items based on local trends and competitor analysis. Its marketing insights cover effective promotional campaigns when competitors boost sales through promos. Its business analysis helps merchants analyze performance data and identify growth opportunities.